A space in a parent directory's name does not break the apply command that the Claude Security plugin for Claude Code gives for a written patch, because the report path in that command is shell-quoted and can be pasted as is. The command appears together with the patch's summary, its claims, its diffstat, the tests that were run, the `git apply --check` result and the label saying a panel of agents verified it. All of this is found in the finding's note, `F<n>.md`.